**Worked example: an outside editor on a Claude doc**

Priya works in an organization on the Claude Team plan. She has written a product announcement with Claude Docs and wants a freelance editor, Tomas, to review it.

**Inviting.** Priya can invite Tomas by email because the setting Email invitations outside your organization is on in Organization settings > Artifacts. External sharing, the separate setting for sharing with anyone who has the link, does not need to be on for this. Tomas signs in to Claude with the address Priya invited.

**Working.** Tomas asks his own Claude to go through the doc, which it can do within the access he was given. The text his Claude reads becomes part of a chat in his account, and Claude may keep short facts from it in his memory.

**Ending access.** After the job, the organization's Owner has two options.

The broad one is to turn off Email invitations outside your organization. That would stop Tomas and his Claude from opening the doc, and it is the setting that governs his Claude's access, since no separate one exists. It would also block every other invited person until the setting came back on. Accepted invitations would be kept, and pending ones would still expire 30 days after sending.

The Owner picks the narrow option:

1. In Organization settings > Artifacts, under Published artifacts, find the doc marked Shared outside.
2. Open its menu and select "Manage outside access."
3. Select the remove button next to Tomas.
4. Confirm with "Remove access" or "Remove invitation."

This screen lets Owners remove people, but it does not let them change anyone's access level.